**Identifying which version a ZIP archive contains**

An Artifact version archive from the Claude Compliance API describes itself. The publish time is in `created_at`, formatted as RFC 3339 in UTC and null if unknown. The version's title is in `title`, which falls back to the version's ID when no title is kept. The IDs from the request are repeated in `artifact_id` and `version_id`, while `files` and `omitted_files` cover the included and left-out files. All six fields belong to `files.json`, the index of a ZIP returned by `GET /v1/compliance/apps/code/artifacts/{artifact_id}/versions/{version_id}` with `multi_file_format=zip`.